Consider two agent sessions served from machines or containers that use one common filesystem. Who keeps one session away from the other's memory files? With self-hosted sandboxes for Claude Managed Agents (beta), the developer does. Anthropic is not responsible for separating sessions that share a filesystem, and it leaves you to manage permissions on the directory where the worker puts each attached memory store's working copy, which is `/mnt/memory/`.